Nine tools come with one calendar connection in the Claude marketplace. Five of their names end in `_event`: `create_event`, `update_event`, `delete_event`, `get_event` and `respond_to_event`. Two end in `_events`, namely `list_events` and `search_events`. The remaining pair is `list_calendars` and `suggest_time`. This set belongs to the Google Calendar listing, which connects Google Calendar to Claude for viewing a schedule, managing events and coordinating meetings.